**`/contact_center/closures` in the Zoom Contact Center API**

The closures path sits under the Operating Hours tag. A GET on it lists closures, and a POST creates a closure set. An individual closure set is addressed by `{closureSetId}` and can be fetched with GET, updated with PATCH or deleted with DELETE. In the Zoom plugin from Anthropic's knowledge-work-plugins repository, the operation IDs read:

```
GET    /contact_center/closures                  listClosures
POST   /contact_center/closures                  closuresSetCreate
GET    /contact_center/closures/{closureSetId}   getAClosureSet
PATCH  /contact_center/closures/{closureSetId}   closureSetUpdate
DELETE /contact_center/closures/{closureSetId}   closureSetDelete
```